**I'm new to this. If I add the Paycor WISE Assistant plugin to Claude, do I have to learn special commands, or keep Paycor open in another window to get answers?**

No on both counts, according to the plugin's Claude marketplace listing. Paycor WISE Assistant, Paycor's AI-powered assistant, works through natural language, so you type ordinary questions. The listing names three things you can do that way: ask questions about your workforce, find answers to questions about HR functions, and receive guidance on administrative tasks. The guidance applies to supported administrative tasks, a qualifier that the listing itself includes. All of this happens "without leaving Claude or switching between applications."